An employment lawyer needs the workers' compensation standard for a translator who will work from a state her research subscription barely covers, and the search comes back nearly empty. The "no silent supplement" rule of the worker-classification skill in Anthropic's employment-legal plugin governs what happens next. When the configured legal research tool returns few or no results for a jurisdiction-and-purpose combination, Claude reports what was found and stops. It does not fill the gap from web search or model knowledge without asking.

Claude states how many results came back and that coverage appears thin, then offers four options: broaden the search query, try a different research tool, search the web with results tagged `[web search — verify]` to be checked against a primary source before relying, or flag as unverified and stop. The skill's reason is that a lawyer decides whether to accept lower-confidence sources.